Azure's managed identity token cache keeps each resource's token for a window of up to 24 hours, measured from `iat` to `exp`, and Azure offers no way to force an early refresh. For Claude API Workload Identity Federation, this rules out refreshing early as a workaround for a short issuer lifetime. An Anthropic federation issuer on its 1-hour default rejects such tokens, and the exchange returns an opaque `401` `authentication_error` with the message `Authentication failed`. The fix is `max_jwt_lifetime_seconds: 86400` on the issuer, which also keeps a leaked token exchangeable longer.